**From a one-person prototype to many accounts**

An assistant that began as a personal prototype and now serves many accounts needs new code around Claude's saved files. Each account should get its own memory directory, and users should be authenticated. Both measures go in the application's tool handlers. A backend based on a reference implementation lacks them, since those implementations include no access control. This requirement applies to any multi-user system built on the Claude API memory tool, which stores files that persist between sessions.